To try a different direction in Claude Code while keeping an existing conversation exactly as it is, a user needs a copy of the history under a new session ID. That operation is forking, available through the `--fork-session` flag or the `/branch` command. Whereas resuming continues the same session and adds to it, forking leaves the original session untouched.